**Testing feed calibration after regulatory-legal setup**

After setup, a user of the regulatory-legal plugin in Anthropic's claude-for-legal repository needs to learn whether the feeds match the materiality threshold, meaning the user's own definition of which developments matter. The cold-start-interview skill recommends one command as the first to try because it answers that question right away. The command checks the regulatory feeds and filters rulemaking, guidance and enforcement against the watchlist of regulators to produce a digest:

```
/regulatory-legal:reg-feed-watcher
```